**Q: What's a "batch action"? It came up while I was wiring the computer use tool into my Claude agent.**

A batch action is a single Claude turn that contains several member tool calls of the computer use tool or of the browser use tool. These two tools have stricter rules than the rest of the Claude API, which normally lets you schedule a turn's tool calls however you like.

Three rules apply to a batch action. Run the calls sequentially, in the order they appear. Stop at the first failure. Answer the calls you skipped with the exact text that the tool in question defines, so don't compose your own wording. If the third of five calls fails, the fourth and fifth are not executed, yet each still gets a `tool_result` in the next user message.